One tool is listed for the Booking.com plugin, the Claude marketplace plugin for finding hotels, homes and other places to stay. Someone who checks the "Tools" part of the plugin's page on claude.com, to see what the plugin makes available in Claude, will find a single entry. The name of that entry is `accommodations_search`.